Whether a fixed output format keeps a briefing clear is something participants can test in Anthropic's `anthropics/agent-sdk-workshop`: remove the template, rerun the agent, and see if the result is muddier. The template in question is HEALTH/SIGNALS/RISKS/PLAY. It comes in the starting system prompt of the Account Intelligence Agent, the same prompt that carries the instruction "don't just summarize the data, interpret it."